An SVG uploaded to a Claude Doc drops out when the Doc is exported to Word or PDF, and a Doc does not take pasted SVG, only an uploaded picture. A math figure headed for a Doc is saved as a PNG for that reason. Artboards, the printed pages on a Design canvas, work differently and receive the `<svg>` element itself. This account and the resulting instruction to Claude come from `rendering/claude-artifact.md` in the `k12-lesson-plan-creation` skill, found in anthropics/k12-teacher-skills on GitHub.